**One script, two kinds of request**

An SDK script for customer-owned storage in the Enterprise Frontier Safeguards (EFS) beta might first register a bucket and later attach it to a workspace. The first call targets External Storage, and the Anthropic SDK adds the credential, `anthropic-version` and the beta header unprompted. The attach call is a workspace request that sets `inference_data_privacy`, as is a detach call, and there the SDK omits the beta header. For those calls your code must pass the value `efs-2026-10-01`, the value of the `anthropic-beta` header.